An architecture firm's staff report that huge drawing sets won't attach on claude.ai. The developer who runs the firm's screening server searches its logs and finds no request for those files at all.

This is the size limit on file checks, the Inference hooks beta for Claude Enterprise organizations. A covered file over the organization's limit gets no file frame, which is the request normally sent to the AI security server. Anthropic refuses that file by default, so the server never sees it.

There are three cases where Anthropic doesn't refuse an oversized file: in shadow mode, outside the rollout percentage, and under the **Allow with no check** setting. The file still gets no file frame in those cases. If the firm wants big drawing sets to go through, **Allow with no check** permits them, with the trade-off that the server gives no verdict on them.